Two questions keep reaching an associate who is preparing her firm's AI rules: whether contractors are bound by them, and which uses of AI need permission first. The first two items on the checklist of the policy-starter skill, part of the ai-governance-legal plugin in Anthropic's claude-for-legal repository, are where those questions belong.

The Scope section of an AI policy says who the policy applies to (all staff, certain roles, contractors), which tools it covers (GenAI only, all AI, specific vendors), and what data is in or out of scope. The Permitted and prohibited uses section sets out the approved categories, the red lines, and the "ask first" cases. If she selects both in the scope interview, Claude drafts them from published model policies and puts a `[review]` flag on each choice point, leaving the decision to an attorney.